Customer-managed keys and zero data retention leave Inference hooks file checks unchanged. File checks, in beta for Claude Enterprise organizations, send the details of a covered claude.ai upload to the organization's AI security server, which can allow or deny it before the file is stored or reaches Claude. An organization using either arrangement gets that same behavior.